# Design note: where a managed MCP server's client secret can live

Claude Desktop's OAuth settings for a remote managed MCP server can be entered in three places. The first is the Enterprise Admin Console (claude.ai → **Organization settings**), where the **Connectors** page under **Desktop 3P** gives each remote entry under **Managed MCP servers** an **OAuth** menu. The second is the in-app configuration window, which has the same fields. The third is an MDM or bootstrap configuration, which expresses them as the `oauth` keys of a `managedMcpServers` entry.

The default position is to have no secret. One is added only if the identity provider, the vendor's OAuth service, refuses sign-in without it.

**In the console.** The **Client secret** field stores a value for a single kind of client: a Google OAuth client of the **Desktop app** type. Three conditions apply together. The value starts with `GOCSPX-`, **Authorization server** is exactly `["https://accounts.google.com"]`, and **Tenant ID** is empty. The console accepts this secret because Google doesn't regard a Desktop-app client secret as confidential. A Google **Web application** secret shares the prefix yet is confidential, so administrators should always create the Desktop app type.

**On the device.** For every other identity provider, a console-configured server gets its secret from a script on the device, named by path in **Client secret helper script**.

**In a delivered configuration.** The Google-only limit belongs to what the console stores. A configuration that arrives by MDM or from a bootstrap server can place the secret of any identity provider inline in `oauth.clientSecret`, in place of a helper script.